The `agents().create()` call, written in full as `client.beta().agents().create()` in the Anthropic Java SDK, is a setup step for Claude Managed Agents (beta). A production application should not run it in the request path, the code that executes for each incoming request. That code starts sessions with an agent ID stored earlier. Creating an agent from Java code is intended for cases where provisioning has to be programmatic; otherwise, version-controlled definition files synced with `ant apply` are recommended.